**Can I animate Sonnet 5.6's reasoning as it happens?**

*Our designer mocked up a chat UI where the thought process scrolls by live before the answer. We're on Claude Sonnet 5.6 with the TypeScript SDK. Feasible?*

Not as mocked up. You can request thinking summaries from the Claude API like this:

```typescript
thinking: { type: "adaptive", display: "summarized" },
```

On Claude Sonnet 5.6, and on Claude Opus 5.6 too, a summary is delivered only once its thinking block has finished. While that block is still in progress, there is no summary text to scroll. A design that fits this behavior shows a "Thinking..." label when a `content_block_start` event has `content_block.type` equal to `"thinking"`, then fills in the summary from `event.delta.thinking` when the `thinking_delta` content arrives.